**Code review: a shell script that retags a Claude project**

The script calls Update Project Tags in the Claude Admin API (in beta for eligible Claude Enterprise organizations). The organization's tag keys are `team` and `stage`. The goal is to set `team` and clear `stage`. The draft sent two requests with these bodies:

```json
{"tags": {"Team": "search"}}
```

```json
{"tags": {"stage": ""}}
```

**Comment 1: letter case.** Names in `tags` must equal a tag key's `key` exactly. `Team` isn't `team`, so the first request fails with HTTP 400 and error code `unknown_tag_key`.

**Comment 2: clearing a value.** String values must be 1 to 256 characters long, so `""` isn't a valid value. Use `null` to remove a tag. Omitting `stage` wouldn't work either, because unnamed keys keep their values, and an empty `{}` changes nothing.

**Comment 3: one request instead of two.** A single `tags` map can carry up to 64 tag keys, and its changes to the named project all apply or none do. Splitting them gives up that guarantee, since one request can succeed while the other fails.

**Comment 4: handling `503`.** The draft logged "no change made" on `503`. That message can be wrong, because a write that returns `503` may have applied. Retrying it is safe, so send the same request again.

Revised call:

```bash
curl https://api.anthropic.com/v1/organizations/apps/projects/$CLAUDE_PROJECT_ID/tags \
    -H 'Content-Type: application/json' \
    -H 'anthropic-version: 2026-10-21' \
    -H 'anthropic-beta: ce-project-tags-2026-10-09' \
    -H "Authorization: Bearer $ANTHROPIC_API_KEY" \
    -d '{
          "tags": {
            "team": "search",
            "stage": null
          }
        }'
```